**User namespace errors in Claude Code sandboxed commands**

User namespace errors affect programs that create user namespaces, such as Chromium and rootless Podman, when they run in a Claude Code sandboxed command on Linux or WSL2. A sandboxed command is a shell command that Claude runs with Bash sandboxing on. Three messages belong to this group, each with its own fix:

- `No usable sandbox!` (Chromium): pass `--no-sandbox`, which disables Chromium's sandbox for web content.
- `cannot clone: Operation not permitted` (Podman): exclude only the needed commands through `sandbox.excludedCommands`, which lets them run unsandboxed with your access.
- `unshare: unshare failed: Operation not permitted`: see `sandbox.allowNestedUserNamespaces`, which can let code escape the sandbox.